**Secure sign-in form: sites where it doesn't appear**

The secure sign-in form, which Claude can show in Claude Desktop when a Claude in Chrome task needs a login, isn't available on every site. If the form doesn't appear, the user should sign in on the website personally. The password should not be typed into the chat with Claude as a substitute for the missing form.